`system.message` is an event type in Claude Managed Agents that carries a system instruction into a session that is already running. The instruction applies to the turn in which the event is sent and to every later turn. It matters because the agent's own `system` field cannot change during a session. The Messages API handles the same need differently, by appending a message with `role` `"system"` to the `messages` array.